**Q: My wallet CSV has no column called `address`. I assume the Tres wallet upload just rejects the file?**

No. The tres-wallets-upload skill, part of the TRES Finance plugin for Claude Code, handles that case by asking you a question. When an uploaded CSV lacks an `address` column, the skill tells Claude to ask you to map which column contains the wallet address. Header handling is already flexible before that point: names are normalised case-insensitively with spaces stripped, and `identifier` is accepted as an alias for `address`. If the address column is still missing, you point out the right one.